**Can I change the way Claude Code looks in the desktop app, like giving it a theme or my own branding?**

Yes, there is a plugin for that in the Claude marketplace called Modify Your Claude Code Desktop by MakeBox. It customizes the appearance of Claude Code inside the Claude desktop app, and it gives you two routes. One is to pick from 39 themes that come with moving backgrounds. The other is to make your own design, using your colors, logo, sound, buttons and links. For your own branding, the second route is the relevant one, since it is where your logo and color choices go.